A checklist that Hyun-woo Wang inherited from a colleague says to paste a Workspace identifier into the encryption key's policy. The colleague worked with AWS KMS, while Hyun-woo's key is on GCP, and he wonders whether the step applies to him. It does not. The identifier in question is `compartment_id`, which names a Claude Platform Workspace's encryption compartment and appears in the `BetaWorkspace` object from the beta Create Workspace endpoint, `POST /v1/organizations/workspaces`. For a customer-managed encryption key (CMEK) on GCP or Azure, Anthropic enforces the binding between key and compartment automatically, so the key configuration does not need to mention `compartment_id`. The step belongs to AWS KMS keys that aren't bound to a user profile. Hyun-woo still follows Anthropic's CMEK integration guide for the rest of the required key configuration.